**Avoiding hand-written deadline logic**

Building your own raw HTTP poll loop for Claude Managed Agents events comes with an extra job: the loop itself must impose a limit on total elapsed time. Python developers can skip that work by using the SDK, where timeouts and retries are already handled in a sane way. For Server-Sent Events the beta call is `client.beta.sessions.events.stream()`, and for page-by-page polling it is `client.beta.sessions.events.list()`.